**Tracking mouse movement and animating over time**

*I hooked `ui.pointer` expecting a stream of mouse-move events for my Claude Code mod's backdrop. Nothing arrives until I click. And how do I animate without input?*

Moving the pointer never fires `ui.pointer`; that event is for clicks on the backdrop. Movement is read inside the shader instead, by looping over `pointers` and using each pointer's `at` position. For animation that runs on its own, import `time`, which holds the seconds since the shader started.

```typescript
import { picture, pointers, shader, time } from 'claude-code/shader'
```

Both come from the `claude-code/shader` module that Claude Code provides to shader files. A shader backdrop is drawn by the `Shader` element in the Desktop app's Code tab and needs Claude Code v2.1.326 or later there.